To bring up Zoom Contact Center chat in an Android app, the Zoom plugin's Kotlin sample attaches its listener before logging in and logs in before showing the interface. It starts with `ZoomCCInterface.getZoomCCChatService()`, then calls `service.init(ZoomCCItem(entryId = chatEntryId, sdkType = ZoomCCIInterfaceType.CHAT, serverType = CCServerType.CCServerWWW))`, then `service.addListener(...)` with a `ZoomCCChatListener`. The last two lines are:

```kotlin
service.login()
service.fetchUI()
```

This sequence is labeled the "Chat Pattern" in the Contact Center skill of the plugin, found in the anthropics/knowledge-work-plugins repository.